**Q: To view another participant's screen share in the Zoom Video SDK for Windows, I use the share object handed to me in the share callback. Have I got that right?**

You have. In the example from the Zoom plugin's "SDK Architecture Pattern" guide (anthropics/knowledge-work-plugins), the subscription happens inside `onUserShareStatusChanged`, a callback of the `IZoomVideoSDKDelegate` class your app implements. That callback receives the share helper, the user and an `IZoomVideoSDKShareAction`, and you call `subscribeWithView` on the share action:

```cpp
void onUserShareStatusChanged(IZoomVideoSDKShareHelper* helper,
                              IZoomVideoSDKUser* user,
                              IZoomVideoSDKShareAction* shareAction) override {
    shareAction->subscribeWithView(shareHwnd, ZoomVideoSDKVideoAspect_Original);
}
```

This call takes two arguments, `shareHwnd` and the aspect `ZoomVideoSDKVideoAspect_Original`, whereas the guide's video canvas subscription also passes a resolution.